**Can plugin evals run in parallel?**

*My `claude plugin eval` suite in Claude Code crawls along one run at a time. If I set parallelism to 20 or so, do I get 20 times the throughput?*

Parallel runs are available, but not at that level or with that effect. The `-j` option, also written `--concurrency <n>`, runs up to that many agent runs at once. It accepts values from 1 to 8, and the default is 1.

```bash
claude plugin eval . -j 4
```

All of the concurrent runs share your account's rate limit. Raising the number therefore shortens wall-clock time, but it does not push throughput past that limit. Results keep case order, so running in parallel doesn't reshuffle them.